Fifteen minutes is the window a user has to enter the code and approve a Zoom app after a device has obtained its device code. The Zoom plugin's OAuth flows guide (anthropics/knowledge-work-plugins) warns that authorization must therefore be completed quickly. Once the time runs out, further polling cannot succeed and the device has to start Zoom's Device Authorization Flow over; the token endpoint reports this condition with the error code `expired_token`.